A construction company's serverless function turns down some site managers' pleas for a bigger monthly Claude allowance. When a network timeout hides the response, the developer wonders whether resending the call is dangerous.

Resending is safe. On Claude Platform, the Spend Limits API, which serves Claude Enterprise organizations only, treats each plea as a spend limit increase request. The function declines one with `POST /v1/organizations/spend_limit_increase_requests/{id}/deny`, using an Enterprise Admin API key that has the `write:spend_limits` scope.

The outcome of a repeat call depends on the request's status:

- If it is already `denied`, the endpoint answers with HTTP 200 and the existing resource, so the function can count the retry as a success.
- If it is already `approved`, the endpoint rejects the attempt. The function should read that rejection as a conflicting decision, such as an admin having said yes in the meantime.